Lucía runs an MCP server that searches a recipe catalog. She has started prefixing each result with a homemade text tag to describe what came back, because she wants to label the output of a call and not only the tool itself. She asks whether a standard way to do this is planned.

In Model Context Protocol terms, this idea is tool response annotations: annotations attached to a tool's response. The charter of the MCP Tool Annotations Interest Group lists whether tool response annotations should be added to the protocol as an open question, so Lucía should not treat them as decided. Exploring them is in scope under the group's work on the future of the annotation model. She can describe her workaround as a use case in the #tool-annotations-ig Discord channel. The group recommends; the SEP process makes any specification change.